**Q: If `/pre-meeting` searches a system and finds nothing for my client, I assume that part of the prep doc gets marked as pending. Right?**

No. The pre-meeting skill in Anthropic's Claude for Financial Advisors plugin treats an empty search as an answer. When a `source-extract` subagent, the helper that reads one system, returns `NOTHING FOUND`, the system was reached, was searched and holds nothing for the household. The prep doc then says:

*"Nothing found in [system] for [household] — searched [what the read reports it searched]"*

The skill rules out a "— pending" marker here, since that marker says the data is still to come. It also rules out asking the advisor to choose among candidate records, since that question would imply the read found someone else.